On Claude Enterprise plans, the Identity & Access admin permission (View or Manage) on a custom role opens the Organization and access page only partially. The unlocked sections are single sign-on (SSO/SAML, group mappings, provisioning), verified domains and domain memberships, IP allowlist, session settings, restrict organization creation, and organization merger requests. The rest of the page, including the organization name, default capability settings, and the organization-wide system prompt, still requires the Owner role.